A board member running a co-op's annual-report generator from a café sometimes gets nothing back after a long wait. The tool allows a very long reply and sits silent until the whole report is ready.

Some networks might drop a connection that stays idle for a while, and the request can then fail or time out with no response from Anthropic. For this reason, a large `max_tokens` (the cap on output length) should be avoided without streaming. The streaming Messages API is the option to consider for longer-running requests, and in the Anthropic Python SDK it is reached with `stream=True` on `client.messages.create()` or through `client.messages.stream(...)`.

The SDK also turns on a TCP socket keep-alive option, which lessens the effect of idle connection timeouts on some networks. If the generator passes a custom `http_client` to the client, that can override the keep-alive setting.